An `ant` profile, the name under which Claude's command-line tool stores a sign-in, holds on to its organization and workspace. Later sign-ins under the profile reuse both, and `ant auth logout` leaves them in place. There are two ways to work in another organization or workspace. You can change the profile's organization or workspace and sign in again, or you can sign in under a new profile, which the sign-in creates if it doesn't exist:

```bash
ant auth login --profile work
```